**Q: Where are the actual numbers in a Claude Rate Limits API response? I was looking for a top-level field for requests per minute.**

The numbers are in the `limits` list. Each rate limit group in the response carries a list of `{type, value}` pairs, where `type` names the limiter and `value` is the configured limit. Limiter types include `requests_per_minute`, `input_tokens_per_minute` and `output_tokens_per_minute`. An example for a model group:

```json
"limits": [
  { "type": "requests_per_minute", "value": 4000 },
  { "type": "input_tokens_per_minute", "value": 10000000 },
  { "type": "output_tokens_per_minute", "value": 800000 }
]
```

Find the pair whose `type` you want and read its `value`. Groups can carry different limiters: a `batch` group, for instance, can show `enqueued_batch_requests`.